The Binder Gauntlet developability reference (Anthropic's anthropics/life-sciences repository) lists proxies for stability and designability. One is monomer re-prediction, reporting the pLDDT confidence score and RMSD to the design. Another is inverse-folding log-likelihood of the sequence on the designed backbone from ProteinMPNN/SolubleMPNN, plus an ESM-family pseudo-log-likelihood if available. The backbone is also redesigned N times to report median sequence identity and how many redesigns refold, with high recovery and many refolding alternatives indicating a designable, robust backbone. Sanity checks look for helix capping residues, no buried unsatisfied polar side chains in the core and no large internal cavities.